An inventory-reconciliation agent has a custom database lookup and can also ask a stronger model for guidance. Its developer finds a response holding an unanswered guidance request, yet the stop reason is `"tool_use"` where she expected `"pause_turn"`.

This is the defined behavior of the Claude advisor tool (beta, type `advisor_20260301`, header `advisor-tool-2026-03-01`), through which an executor model consults an advisor model server-side. When the executor leaves an advisor call pending and also calls a client tool in the same turn, the Messages API response ends with `stop_reason: "tool_use"`.

Her application runs the database lookup and sends back the `tool_result` block for it. The pending advisor call then runs at the start of that next request. Had the executor called no client tool, the same dangling advisor call would have produced `stop_reason: "pause_turn"`, with the advisor running on resumption.